Dimensions, in Claude Platform's legacy usage report, are the attributes that a request can filter on and group by. `/v1/organizations/usage_report/messages` has seven:

- API key
- workspace
- model
- service tier
- context window
- data residency
- speed

Each one serves both purposes: narrowing the usage that is reported and splitting the results. The endpoint belongs to the legacy Usage and Cost API for Claude Console organizations. The Usage and Cost Analytics API, in beta and intended for new integrations, offers more grouping and filtering dimensions.